A partner at a law firm asks whether practicing lawyers ever look at an AI model's legal output before release, or whether it is judged only by automated tests. At Harvey, during early access to Claude Opus 4.6, both happened. According to Anthropic's February 9, 2026 article, Harvey's research team brought in experienced lawyers to test the model on legal tasks while also running it through BigLaw Bench, Harvey's benchmark for real-world legal work. One of Harvey's internal lawyers ran a single query and said the output felt "smart and analytical, like it's actually thinking." Anthropic wrote that agreement between structured evals and subject matter experts is a strong signal.